A craft brewery's batch-tracking app runs on Claude Managed Agents, and the head brewer wants to sign off before the agent reorders hops. The developer plans to adopt Anthropic's TypeScript reference custom tool loop, the production-grade event loop that runs the app's own tools and handles approvals, reconnects and retries. The lockfile has not been touched in a long while.

Check the installed version of `@anthropic-ai/sdk` before copying anything. Permission policies on custom tools, under which a call carries an `evaluated_permission` such as `allow` or `ask`, first arrived in version 1.19.0. The reference loop needs that release or a later one and does not work on an older SDK. Update the package, confirm that the resolved version is at least 1.19.0, and then build the loop on the beta namespace `client.beta.sessions`.

```bash
npm install @anthropic-ai/sdk@latest
```